Suppose a coordinator agent in a Claude Managed Agents multiagent session (beta) tells a subagent to go ahead and run a certain command. That instruction is not the client's intent when the server weighs the resulting tool call. The coordinator's messages to subagents are excluded, and the client itself has no messages in a subagent thread, which leaves that thread with no content that qualifies. This rule belongs to the tool permission policy named `auto`.